Backdrop, the animated-background plugin for Claude Desktop made by BasaltLabs, holds the "Verified" developer tier in the Claude marketplace. The marketplace explains the tier in these words: "Verified plugins come from developers whose identity Anthropic has verified." For Backdrop, the label therefore refers to Anthropic's verification of the identity of its developer, BasaltLabs.